**With an `org:admin` token, can I run the whole organization from Terraform and never open the Console?**

Not entirely. On the Claude API, a credential with the `org:admin` scope lets the Anthropic Terraform provider manage organization resources such as workspaces, service accounts, federation issuers and federation rules. Even so, certain changes have to be made in the Claude Console.

One example is managing a federation rule that itself grants the `org:admin` scope. Holding `org:admin` doesn't let Terraform handle that rule, so treat it as a Console task instead of an `anthropic_federation_rule` to apply. It is an example, not the only such change.